**Should my harness use some signal to decide that a Claude Sonnet 5.5 turn has been quiet too long? What does it send?**

Count consecutive tool-calling steps that give the user neither text nor a progress update. After several in a row, five for example, append a one-turn reminder after the latest tool results, sent as a turn-scoped system message (in beta):

```text
The user hasn't heard from you in a while: say in a few words what you're doing, then continue.
```

Cap it at two or three reminders if the turn stays quiet, because Claude Sonnet 5.5 can treat frequent harness text after tool results as a possible prompt injection. Keep every reminder in the conversation history on later requests, which leaves the prompt cache and preserved thinking intact.